**We call a few different Opus 4 versions. Each one gets its own rate limit bucket, right?**

Not when they belong to the same rate limit group, a set of model versions that share limits. In the example organization response for Claude's Rate Limits API, the model group with `display_name` "Claude Opus 4.x" lists five strings in `models`:

- `claude-opus-4-5`
- `claude-opus-4-5-20251101`
- `claude-opus-4-6`
- `claude-opus-4-7`
- `claude-opus-4-8`

That entry has a single `limits` list with `requests_per_minute`, `input_tokens_per_minute` and `output_tokens_per_minute`, and all five strings count against it. Under that grouping, moving traffic from `claude-opus-4-6` to `claude-opus-4-8` leaves it within the same limits. Anthropic can move models between groups, so read `/v1/organizations/rate_limits` for your current membership.